The team behind a spreadsheet-formula assistant is choosing which model new installations use by default. One engineer nominated a Claude Mythos model after seeing its ID among those that Amazon Bedrock serves.

Both Mythos IDs do exist on the `bedrock-mantle` endpoint of Claude in Amazon Bedrock: `anthropic.claude-mythos-5-1` for Claude Mythos 5.1 and `anthropic.claude-mythos-5` for Claude Mythos 5. Each has limited availability, though, and each carries the access status "Active (verification required)" where open models show "Open". Anthropic's support article at `https://support.claude.com/articles/14604842` is the reference for that limited availability.

Since the assistant runs in customers' own AWS accounts, a safer default is a model open to all Amazon Bedrock customers, for instance Claude Fable 5.1 (`anthropic.claude-fable-5-1`) or Claude Sonnet 5 (`anthropic.claude-sonnet-5`). The two Mythos IDs can stay as an optional setting for accounts that have access.